At a ski resort, an operations agent asks the resort's software to read snow depths, close trails and change lift hours. The developer's loop runs every request the moment it arrives, which is wrong for some of them. In Claude Managed Agents, each request to a custom tool (a tool your own code runs) arrives as an `agent.custom_tool_use` event, and its `evaluated_permission` field tells a Python client how to respond.

With `"allow"`, run the tool and send a `user.custom_tool_result`. With `"ask"`, send a `user.tool_confirmation` first, then run the tool and send its result only if the call was approved. A denied call needs nothing from the client, because the server answers it.

```python
if event.type == "agent.custom_tool_use":
    match event.evaluated_permission:
        case "allow":
            ...  # run the tool, send user.custom_tool_result
        case "ask":
            ...  # send user.tool_confirmation; run and send a result only if approved
    # On deny, do nothing: the server answers the call itself.
```